Work left half done because a peer agent posted a warning, or a pause over a trivial side effect, shows Claude Opus 5.6 being more cautious than an agentic task may require. The remedy is to tell the model when to carry on, when to ask, and when the user's permission settles the matter. Since Anthropic saw the effect differ from task to task, trials should cover your own workload, with cases where halting is the right outcome. Those instructions form the check-in-reducing text, placed at the end of the system prompt.